`agent_identity.kms_key.provider` (`CMA_AGENT_IDENTITY__KMS_KEY__PROVIDER`) tells a self-hosted Claude Managed Agents server which key management service holds the key that signs agent tokens. Its two values are `aws_kms` and `gcp_kms`. Setting it makes `agent_identity.kms_key.key` (`CMA_AGENT_IDENTITY__KMS_KEY__KEY`) required. The form of that second value depends on the provider: `aws_kms` takes the key's ARN, and `gcp_kms` takes the resource name of one key version. Using `kms_key` rules out `key_file` and `key_secret`, since only one signing key location is set.